mcp.arfiti.com is the address that Claude reaches when it works with the Arfiti finance system through the Claude marketplace plugin for that system. The component that makes this connection is the plugin's connector, whose name is simply Arfiti. The marketplace listing for the Arfiti plugin describes it with the words "Connects to mcp.arfiti.com".